A ferry-timetable app has Claude return "field: value" lines with citations enabled, but its parser assumes one response block per field and loses half the references.

In the Claude API, a cited text block may hold just a value or an entire line. So rebuild the lines first: read `text` blocks in order, break at each newline, and attach a block's `citations` to every line containing part of its text. Then drop lines without a colon, split at the first colon, trim, and ignore unrequested names such as a closing note. This Python function works on the response's JSON `content` list:

```python
def parse(content, fields):
    lines = [["", []]]
    for block in content:
        if block["type"] != "text":
            continue
        for i, part in enumerate(block["text"].split("\n")):
            if i > 0:
                lines.append(["", []])
            lines[-1][0] += part
            if part:
                lines[-1][1] += block.get("citations") or []
    result = {}
    for text, citations in lines:
        if ":" not in text:
            continue
        name, value = (s.strip() for s in text.split(":", 1))
        if name in fields:
            result[name] = (value, citations)
    return result
```

Afterward, check each field for a value and a citation; the API guarantees neither.